A mistaken filter value in a TRES Finance ledger link raises no warning; the view simply comes up broken or empty. For that reason Claude is told to check with the user first whenever a request is unclear, such as "Q1" with no year attached, or "USDC" in an organization that has several variants of it. Unrequested parameters are left out too, because the dashboard supplies its own defaults and the additions would only be noise. These instructions belong to tres-ledger-link, a skill in the TRES Finance plugin for Claude Code.